Omnisend MCP, the Claude marketplace listing for working on Omnisend marketing from Claude, describes an order of steps for drafts. Users first review and edit their drafts. After that, they decide when to send campaigns or when to activate automations. In this description, the choice of timing for sending and for activation is the user's.